Before shipping a cleanup script, the developer of a music-school scheduling tool lists a worry: many agent jobs share the same setup and uploaded teacher rosters, and removing one job might take those along. Each job also produces a timetable file.

Deleting a session in Claude Managed Agents (beta) leaves the shared pieces alone. Memory stores, vaults, skills, environments, and agents are independent resources, unaffected by session deletion. Files uploaded through the Files API, such as the rosters, are unaffected too.

The timetable is what's at risk. Files that the session itself produced are scoped to it and are permanently deleted along with its filesystem. The script must download whatever is worth keeping first. A file written at the end of the last turn can take a few seconds after the session goes `idle` to be listed, so confirm it's there. Then, in Python, call `client.beta.sessions.delete(session.id)`.